Getting a reply whose first words are already the answer, with no reasoning phase before them, is possible on a few Claude models through the Messages API. Lower effort is the recommended thing to try first, since it reduces how readily and how deeply Claude thinks. If thinking must be off altogether, confirm that the chosen model accepts the value, because other models do not, and then send it in the request:

```text
thinking: {"type": "disabled"}
```